To predict which organizations will start recording activity, look at profile links and ignore the organization tree. Sitting above a Claude Console organization as its parent, or beside it under the same parent, doesn't bring recording with it. Being an eligible organization linked to the same Verification Portal profile at portal.anthropic.com does, and a link made later can have the same effect. This is how the Compliance API turns on after a Claude Platform on AWS customer accepts the Enterprise Frontier Safeguards (EFS) beta terms.